**Workload Identity Federation leaves no API token to revoke**

Workload Identity Federation is how the setup component of Anthropic's MCP tunnel Helm chart authenticates in programmatic access mode. One consequence shows up during tunnel token rotation on Claude Platform MCP tunnels (research preview): no API token exists that needs revoking. The rotation consists of incrementing `tunnel.tokenVersion` in `values.yaml` and running `helm upgrade` with `--set setup.force=true`, with no revocation step attached.